# Code review: a hard-coded Claude API key in a Python pull request

The pull request adds a Python script that will run on a third-party CI/CD platform. In the submitted version, the author's real Claude API key stood where the placeholder appears here:

```python
my_api_key = "your-api-key-here"
```

**Comment 1, blocking.** With a third-party provider, a Claude API key never belongs directly in code or in configuration files. Add it to the CI/CD platform as an encrypted secret. Also confirm that we trust this vendor's reputation, since uploading the key gives the platform's developer access to our Claude Console account.

**Comment 2, suggested fix for local runs.** Run `pip install python-dotenv`, then create a `.env` file in the project directory with this line:

```
ANTHROPIC_API_KEY=your-api-key-here
```

Replace the assignment with code that loads the file and reads the environment variable:

```python
from dotenv import load_dotenv
import os

load_dotenv()
my_api_key = os.getenv("ANTHROPIC_API_KEY")
```

**Comment 3, blocking.** The branch has no ignore rule for the new file. Secrets stored locally with dotenv require the `.env` files to be added to the source control ignore file. We use git, so add `.env` to `.gitignore`; otherwise the secret could be distributed publicly by accident.

**Comment 4, action outside the code.** If there is any suspicion that the committed key was compromised, revoke it immediately. Log in to the Claude Console, go to the API keys page at platform.claude.com/settings/keys, click the three horizontal dots next to the key, and choose "Delete API key."